Juno, an AI health assistant for chronic illness, relied early on on a fine-tuned model. Its team then found that prompting Claude, and moving to each newer release, beat what fine-tuning gave them. They shifted to a system prompt and refined it over three to four months, reaching roughly 4,000 lines, so that it would perform consistently well for their users. The account comes from the Claude customer case study on Juno.